**Q: I'm new to Claude Code and don't know any plugin names yet. Is there some way to just look around at what's available?**

Run `/plugin` on its own in a Claude Code terminal session:

```text
/plugin
```

With no plugin name, the command opens a panel on its **Discover** tab. That tab lists the plugins from your marketplaces, which are the plugin catalogs added to your Claude Code setup. Start typing to search the list. When a plugin looks interesting, press **Enter** on it to open its details, which show its description. From there you can review the plugin and choose a scope to install it at.